**Same alias, different models after v2.1.354**

Three colleagues at a travel company all type `/model sonnet` in Claude Code, then run `/status` and see different Sonnet versions. Elena, their tech lead, wants to know why.

A model alias is a short name that resolves to a model version, and the result depends on the Claude Code version and the provider. In v2.1.354, `opus` changed to resolve to Opus 5.6 and `sonnet` to Sonnet 5.6. Earlier versions used Sonnet 4.5 on the Amazon Bedrock Invoke API, 4.6 on Claude Platform on AWS, and 5.5 on Claude Models on Google Cloud (Anthropic managed).

The release had two exceptions. In Claude apps gateway sessions, the aliases resolved to the new models only after the gateway offered them. On the Bedrock Invoke API, EU and Asia Pacific regions could keep Opus 5.5 and Sonnet 4.5. Elena compares each colleague's version, provider and region.